The `/fact-check` command of the research agent in Anthropic's claude-agent-sdk-demos repository has Claude give each component of a claim one of five verdicts. TRUE means that strong evidence supports it, and FALSE means that strong evidence contradicts it. PARTIALLY TRUE applies when some aspects are correct and others are not. UNVERIFIABLE applies when the available sources cannot confirm it. MISLEADING is for a component that is technically true but lacks context.